The general counsel of a private company has ten minutes before a call and wants to see quickly what review of the contracts folder found and how much was actually read. Step 5 of the diligence-issue-extraction skill, part of the corporate-legal plugin in Anthropic's claude-for-legal repository, tells Claude to group findings by request list category and sort by severity within each category. The per-category template puts these lines near the top:

```markdown
**Documents reviewed:** [N] of [M] in category
**Coverage:** [All | >$X threshold | Top N]
**Findings:** [N]🔴 [N]🟡 [N]🟢
```

Next comes a "Bottom line" with the one thing the deal team needs to know, then each finding in house format. A closing Gaps list names request list items with no responsive document and documents referenced but not in the virtual data room (VDR).